On the dashboard of a wedding planning assistant, the "questions answered" counter is higher than the number of questions couples asked. The developer increments that counter inside an Anthropic SDK middleware, a function that the SDK runs around the sending of a request to Claude.

The counter is measuring attempts. Anthropic SDK middleware runs on each attempt to send a request, and each of the SDK's automatic retries passes through every middleware again. One API call that is retried twice runs the function three times. Middleware that logs or times a request behaves the same way: it produces one entry per attempt, not one per API call.

To count questions, the developer moves the increment into the application code around the API call, since the SDK returns the result there only after the last attempt. The middleware counter stays, relabeled "send attempts".